The statistical-analysis skill in Anthropic's Data Analyst plugin gives Claude a firm rule for business metrics: "Always report mean and median together for business metrics." Its reasoning is that a significant divergence between the two numbers indicates skewed data, and in that case the mean by itself is misleading. The skill's sample narrative shows such a gap, with a median session duration of 4.2 minutes set against a mean of 7.8 minutes.